Devon is writing an alert for his team's deployment bot, which runs on the Claude Agent SDK. His query looks for log records named exactly `tool_decision` and returns nothing, even though the bot has been calling tools all morning and log export is switched on with `OTEL_LOGS_EXPORTER`.

The name in the query is incomplete. The Agent SDK's audit events export as OpenTelemetry log records whose names begin with a `claude_code.` prefix. The record of an allowed or denied tool call arrives as `claude_code.tool_decision`.

The same prefix applies to the other events he may want to watch: `tool_result` for tool call results, `mcp_server_connection` for MCP server connections and failures, and `permission_mode_changed` for permission mode changes. Devon changes his filter to `claude_code.tool_decision` and searches log records for it, since that is the signal these events use.